"I asked for five and got everything," a developer on a museum audio-guide project writes in the team chat. She ran a list command in the Anthropic CLI (`ant`), the shell client for the Claude API, passed `--limit` with a value of 5, and watched far more than five results scroll past.

The CLI behaved as designed. List endpoints in `ant` auto-paginate, meaning the tool keeps fetching further pages on its own. The `--limit` flag only sets the server page size, the number of items per page, and puts no ceiling on the total. The flag that caps total results is `--max-items N`:

```sh
ant models list --max-items 5
```

That command returns at most five results. Auto-pagination also means she needs no paging loop of her own when she does want the complete list.